Logging in works fine for the schedulers at a glass recycling hauler, but the route planner still never shows as connected in claude.ai. Resetting passwords changed nothing.

The connector uses a Claude Enterprise MCP tunnel, and the usual cause of this symptom is a token endpoint that Claude can't reach. The fix sends the OAuth token exchange through the tunnel:

1. Add a route that sends the authorization server's traffic through the tunnel.
2. With an Owner (Owner or Primary Owner), set the Tunnel OAuth configuration. Put the route's tunnel hostname in **Token endpoint** and in any **Registration endpoint**.
3. During a sign-in, confirm the exchange in the proxy's log.

Members have to connect again after these steps, so the schedulers should be told. Research preview tunnels are covered only on release 3.0.0 or later.